A Deno project that needs Claude on Google Vertex AI should first confirm that it runs Deno v1.28.0 or a higher version, since that is the supported range. The client class is then loaded with `import { AnthropicVertex } from "npm:@anthropic-ai/vertex-sdk"`, where the specifier begins with `npm:`. The package behind that line is the Anthropic SDK for Google Vertex, written for TypeScript and JavaScript.